When a contributor proposes new content for Anthropic's claude-cookbooks repository and the answer is no, the drafted reply should state the refusal directly without being dismissive. Where possible, replies should also give the contributor next steps to act on. Both instructions to Claude come from the Response Tone Guidelines in the repository's `review-issue` command, stored at `.claude/commands/review-issue.md`.